**Q: What packages do I need for the Managed Agents Slack data analyst bot, and how are the clients created?**

The Claude Cookbook recipe for the Slack data analyst bot on Claude Managed Agents (April 8, 2026) is a Python notebook, and one cell installs everything:

```python
%pip install -q "anthropic>=2.0.0" python-dotenv slack_bolt requests markdown-to-mrkdwn
```

Note the version floor: the Anthropic Python SDK is installed at 2.0.0 or later. The setup code then builds two objects, one for each service. `Anthropic()` is the Claude client, and `App` from `slack_bolt` (Bolt for Python, Slack's official app framework) is the Slack app, authenticated with the bot token:

```python
import os
from anthropic import Anthropic
from dotenv import load_dotenv
from slack_bolt import App

load_dotenv(override=True)
client = Anthropic()
app = App(token=os.environ["SLACK_BOT_TOKEN"])
```